**How to find OAuth guidance in the Zoom plugin for Claude**

The partner-built Zoom plugin lives at `partner-built/zoom-plugin` in Anthropic's knowledge-work-plugins GitHub repository and helps with planning, building, and debugging Zoom integrations. A developer working on OAuth authorization for a Zoom app can approach it in this order.

1. **Install the plugin.** The README says to install the directory as a local Claude plugin. Its manifest is at `.claude-plugin/plugin.json`, and the bundled Zoom MCP connectors are defined in `.mcp.json`.

2. **Settle the design with a slash workflow.** The plugin implements explicit slash workflows as skills under `skills/`. The `/setup-zoom-oauth` workflow is for choosing the auth model, scopes, and redirect flow for a Zoom app.

3. **Expect no code from the MySQL example.** The file `skills/oauth/examples/user-oauth-mysql.md`, in the plugin's `oauth` skill, implements nothing itself. It only refers readers elsewhere for implementation details.

4. **Read the concepts file it names.** The example page points to `concepts/oauth-flows.md` within the same `oauth` skill.

5. **Open Zoom's official samples.** The page also lists four repositories under the `zoom` account on GitHub: `zoom/user-level-oauth-starter`, `zoom/oauth-sample-app`, `zoom/server-to-server-oauth-token` and `zoom/server-to-server-oauth-starter-api`. It gives their links without describing them individually.

6. **Triage failures separately.** If the integration breaks, the plugin's `/debug-zoom` workflow is the one meant for triage.

For a developer who opened the MySQL example hoping for working code, steps 4 and 5 are where that page directs the search for implementation details.